**Getting contract markup as tracked changes in Word**

A lawyer who wants contract edits delivered as tracked changes inside Word can use the contract-touching skills in Anthropic's claude-for-legal repository, all of which are written for the Claude for Word sidebar. Vendor agreements, NDAs and SaaS subscriptions go through `commercial-legal:review`. The rest of the set spans several plugins:

- `commercial-legal:amendment-history`
- `ip-legal:ip-clause-review`
- `ai-governance-legal:vendor-ai-review`
- `privacy-legal:dpa-review`
- the diligence extraction in `corporate-legal`

Each of them uses tracked changes as its output mode.